Every new listing on a secondhand-furniture marketplace needs a category, a color and dimensions pulled from the seller's text, and the seller is waiting on the confirmation screen. A validator already rejects malformed or out-of-range values. The developer's worry is paying a large model for a huge stream of small jobs.

Claude Haiku 5.5 fits this shape on Claude Platform: it suits high-volume and latency-sensitive work whose outputs can be checked. All three conditions hold here, and the validator supplies the check.

For a sense of scale, Anthropic ran Claude Haiku 5.5 at `medium` effort, its default level, on a Claude Managed Agents task set of 79 tasks. It passed 93% of attempts for about $0.011 USD per passed attempt. That result comes from a single run, so the developer tries Haiku 5.5 first and prices it on real listings.